A consultant who maintains software for several nonprofits finds that each one uses a different communications product. One sends texts, another runs a phone line, a third sends email newsletters, and a fourth checks logins with codes. Before adding a plugin to Claude Code, he asks whether its guidance is broad enough for all four clients.

The marketplace listing for the Twilio plugin gives the scope of Twilio Skills, the procedural knowledge the plugin includes for AI coding agents. According to the listing, the skills cover SMS, Voice, WhatsApp, Verify, SendGrid, Compliance, and 30+ products. Six areas are named outright, and the "30+ products" figure indicates wider coverage. The consultant can compare his clients' needs with those named areas. The skills tell an agent which APIs to use, in what order, and what to avoid. The listing is at claude.com/marketplace/plugins/twilio-developer-kit.